Tab group awareness is a capability of Claude in Chrome, the browser extension offered to paid plan users on Chrome. Claude can see and work across all tabs that belong to the same tab group, which gives it a larger context for a workflow. In practice, it can reference information from one tab in the group and coordinate its actions across several of them.